**Plan mode in Claude Code: when to use it**

Plan mode is the recommended first step in Claude Code for any task that touches more than a couple of files. In this mode the developer asks Claude for a plan, then reviews and adjusts it before any implementation begins. Its value is early detection: a misunderstanding surfaces in the plan, before it has turned into something like a twelve-file diff. Plan mode is reached by pressing Shift+Tab twice, with the first press entering acceptEdits.